A message that arrives in the wrong protocol state is not by itself evidence of an ordering problem. If the program turns it away at the dispatch point and never touches its body, the gate works as it should. Only handler or parser code that really runs too early qualifies as a finding. This line between rejection and processing is drawn in step 4 of the early reachability audit, within the Claude Security plugin's attack-surface-analysis skill.